**Q: I missed the last few Tuesday sessions on skills in MCP and want to catch up. I assumed the notes would be in the ext-skills repo. Is that right?**

The notes are in a different repository. The Skills Over MCP Working Group publishes its meeting notes in the GitHub Discussions of modelcontextprotocol/modelcontextprotocol, under the category named "Meeting Notes — Skills Over MCP WG":

```
https://github.com/modelcontextprotocol/modelcontextprotocol/discussions/categories/meeting-notes-skills-over-mcp-wg
```

The repository you had in mind, modelcontextprotocol/ext-skills, holds the specification of the Skills extension for the Model Context Protocol (MCP) and the group's documents, such as its decision log. For upcoming sessions, meetings are published at meet.modelcontextprotocol.io, with agendas posted in advance.